`bid_decision_state` is a required enum on the intake form in the claude-for-manufacturing plugin, taking `draft`, `confirmed` or `declined`. Chain 1, which runs from RFQ (request for quote) to quote, gates on this field before the handoff to `quote-build`. The recommendation produced by the `customer-inquiry-intake` skill always arrives as `draft`. Moving it to `confirmed` or `declined` is something only an estimator does.